**Worked example: keeping custom skills when moving to a Team plan**

Priya uses Claude on a Pro plan and has uploaded three custom skills, each teaching Claude one of her workflows. On Free, Pro, Max, and Ultra plans each person uploads skills to their own account, so all three live in hers. She is about to migrate that personal account into her company's Team organization.

Custom skills do not move during a migration from a personal account to a Team or Enterprise organization. Priya therefore saves copies first.

**Taking stock.** She opens her skills list. It shows Anthropic skills, which Anthropic creates, tests, and maintains, alongside the custom skills she uploaded. Each entry has a brief description and shows when it was enabled or uploaded, which helps her decide that two of her three skills are worth keeping. The third has had its switch off for months, and a disabled skill isn't available to Claude.

**Downloading.** For each of the two, she clicks the skill in the list to view its details, clicks the "..." button next to the toggle, and selects "Download." With both copies saved, she migrates.

**New options afterward.** Team and Enterprise plans add ways to distribute skills. Organization owners can provision skills for every user through organization settings. Individuals like Priya can share a skill with colleagues if an owner has enabled sharing, or publish it to the organization if an owner has turned on publishing. After uploading her saved skills again, she chooses to share one with two teammates, since sharing is enabled in her organization.